If an analyst's Databricks account has no permission to read a particular table in Unity Catalog, Claude cannot read it on the analyst's behalf either, provided the analyst signed in to the connector with that personal Databricks account. Data outside the account's permissions stays out of Claude's analysis, and users should keep this in mind when asking questions. Claude's Databricks integration calls this behavior governed access.